An IT administrator at a logistics company is asked every Monday which outside tools, such as Atlassian or GitHub, employees actually use through Claude. Her current method is to message team leads and tally their replies in a spreadsheet.

The Claude API's Get Connector Usage endpoint (beta) replaces that survey. It returns usage metrics for each connector in the organization, for one day or for a date range:

```
GET /v1/organizations/analytics/connectors?date=2026-06-08
```

Rows come back sorted by connector name unless she asks for another sort. Results use cursor-based pagination, so she passes a response's `next_page` value as `page` to read the following rows. The endpoint is available to organizations on a Claude Enterprise plan, and her API key needs the `read:analytics` scope.